# Questions and answers: what Python Agent SDK hooks return

These answers apply to hook callbacks, the functions that run on events, in the Python Agent SDK (`claude-agent-sdk`).

**What type does a callback return?**
It returns `HookJSONOutput`, a union of `AsyncHookJSONOutput` and `SyncHookJSONOutput`. The synchronous member groups control fields, decision fields and an optional `hookSpecificOutput` for event-specific data.

**How does a hook say not to proceed?**
It sets `continue_` to `False`, since the default is `True`. The accompanying message goes in `stopReason`.

```python
return {"continue_": False, "stopReason": "Test suite failed"}
```

**Is the underscore in `continue_` a typo?**
No. Python code writes the trailing underscore, and the key is converted automatically to `continue` when the output is sent to the CLI.

**Does `suppressOutput` hide anything?**
It does not. It is the third optional control field, and setting it has no effect.

**Which field carries updated output in a `PostToolUse` hook?**
`PostToolUseHookSpecificOutput` has two candidates next to `additionalContext`, all optional. Prefer `updatedToolOutput`, because it handles all tools. `updatedMCPToolOutput` applies to MCP (Model Context Protocol) tools alone.

```python
return {
    "hookSpecificOutput": {
        "hookEventName": "PostToolUse",
        "updatedToolOutput": "Output shortened by hook",
    }
}
```

**What can a `UserPromptSubmit` hook return?**
`UserPromptSubmitHookSpecificOutput` defines three optional fields. `additionalContext` and `sessionTitle` are strings, and `suppressOriginalPrompt` is a boolean.

```python
return {
    "hookSpecificOutput": {
        "hookEventName": "UserPromptSubmit",
        "sessionTitle": "Web server setup",
        "additionalContext": "The project targets Python 3.",
    }
}
```